**I was going to implement `read_page` by dumping the HTML and pass download filenames through as plain metadata. Anything wrong with that for Claude's browser use tool?**

Both parts need changing. For page reads in `browser_toolset_20260801`, work from what the page renders, meaning the accessibility tree or the visible text. Raw DOM source can include hidden text, and dumping it delivers that text to Claude.

The metadata isn't neutral either. Whatever a page supplies counts as untrusted input, and that covers the values you report in a `browser_state` block, the content block that describes browser state in a tool result. Tab titles and tab URLs fall under the rule, and so do the `url`, `path`, and `error` of each download. Handle those strings with the same suspicion you apply to body text.